**What method does the Operations plugin's change-request skill follow? Any named stages?**

It follows a change management framework with four stages: assess, plan, execute and sustain. The change-request skill, which belongs to the Operations plugin in Anthropic's anthropics/knowledge-work-plugins repository, tells Claude to apply this "assess-plan-execute-sustain framework" when building the request. The stages are numbered in that order. Assess looks at what is changing and who is affected, Plan prepares communication, training, support and a timeline, Execute covers announcing the change and monitoring adoption, and Sustain measures the results and documents lessons learned.